An engineering manager had one developer with spare hours to give to the Model Context Protocol (MCP) project and did not want them spent on something the project considered low priority. The charter of the MCP Infrastructure Working Group, which runs MCP's shared infrastructure and automation, names its first priorities, all drawn from the group's founding discussion: access and account provisioning, organization invitations, planning and voting tools, meetings, and Discord notifications and MCP bridges. Tasks, owners, dates, and progress are to be tracked on a shared GitHub Project board. The charter describes that board as still to be created and linked, so the manager matched her developer's skills to the five priority areas and looked at the GitHub issues in the relevant repositories, where the group tracks tasks.